Which revision gets cloned and where it lands are independent choices when a GitHub repo is mounted in Claude Managed Agents (beta). Starting from an exact commit means giving its SHA, and starting from a branch means giving its name, as in `{"type": "branch", "name": "main"}`. Both forms go in `checkout` on the `github_repository` resource, while the directory is overridden with `mount_path`. Here is the commit form in Python, with the SHA left as a placeholder:

```python
{
    "type": "github_repository",
    "url": "https://github.com/owner/repo",
    "authorization_token": os.environ["GITHUB_TOKEN"],
    "checkout": {"type": "commit", "sha": "..."},
    "mount_path": "/workspace/pinned",
}
```